During a weekend hackathon, Diego's team cannot get past Zoom's sign-in step. The address they registered for sending users back to their app looks right to everyone, yet Zoom rejects it every time.

They are hitting error 4709, "Redirect URI mismatch". The redirect URI is the address Zoom returns the user to after authorization, and the zoom-oauth skill in the partner-built Zoom plugin (anthropics/knowledge-work-plugins) calls this error the number-one Zoom OAuth error. The URI must match exactly, and small differences count:

```
/callback  ≠  /callback/
http://    ≠  https://
:3000      ≠  :3001
```

The team should compare the two addresses character by character, checking the trailing slash, the protocol and the port. For more help, the skill says to start with `troubleshooting/redirect-uri-issues.md`.